The head of product at a small analytics company is weighing whether to build an integration for Claude and wants to know whether such integrations attract real users. Anthropic's case study of Supermetrics, which builds marketing data infrastructure, gives one data point. Supermetrics launched its Claude connector in February, and according to the case study its active users then grew by an average of 250% month over month. Mikael Thuneberg, founder and co-CEO of Supermetrics, compared it with the company's earlier releases: "Our Claude product has gained popularity faster than anything we've launched before." The figure describes one company's connector for marketing data and is an average across the months since launch.